Microsoft Foundry, as the inference provider for Claude Desktop on third-party (3P), receives model inference at `<resource>.services.ai.azure.com`. When `inferenceFoundryBaseUrl` is set, the host of that URL replaces it. A second host, `login.microsoftonline.com`, handles Entra ID auth and is needed only for interactive sign-in. Allow the hosts that apply to your configuration on the corporate perimeter firewall.